**One Entra tenant with both AKS pods and managed identity workloads**

Suppose a Microsoft Entra tenant has pods on Azure Kubernetes Service (AKS) and also VMs or Functions with managed identities, all calling the Claude API through Workload Identity Federation. Their tokens differ in lifetime: the AKS `client_credentials` tokens default to 60 to 90 minutes, and managed identity tokens run up to 24 hours. The tenant's Anthropic federation issuer has to accept the longer kind. A limit of `86400` seconds covers both paths, and it goes in the issuer's `max_jwt_lifetime_seconds` field.